**I'm cleaning up an older integration that uploads files and manages skills alongside Claude Managed Agents sessions. Can the beta header come off those requests, or will they break?**

It can come off the file and skill requests. Both the Claude Files API and the Skills API have left beta, so neither one needs an `anthropic-beta` header. Their requests still need an `anthropic-version` header and your API key.

Leave the header on the Managed Agents traffic, which is still in beta. Calls to agents, environments, sessions, vaults, deployments and deployment runs require `anthropic-beta: managed-agents-2026-04-01`, and memory store calls use `agent-memory-2026-07-22` instead. The SDK sets those two values automatically, so they concern you mainly in hand-written HTTP code.